After an AI agent at a property management company misbehaves, the operations director opens the staff handbook to see what it says about such an event. It says nothing useful, even though the IT team had filters and access controls running.

Anthropic's "Zero Trust for AI agents" guide separates the two things she is looking at. Technical controls enforce security. Governance policies determine when and how an organization uses AI. Her experience is a common one by the guide's account: many organizations discover during incidents that their existing policies provide inadequate guidance for agentic systems.

The guide treats AI governance policies as a capability with its own three tiers. Foundation is documented acceptable use and incident response policies. Enterprise is a formal governance framework with stakeholder oversight. Advanced is continuous policy enforcement with automated compliance checking.